**If I delete the Microsoft 365 connector from our Office add-in config, will I break it for our Claude Desktop users? Also, why doesn't the one from our admin console show up in Excel?**

Claude Desktop users keep what they have. The Claude for M365 add-ins read `mcp_servers`, while Claude Desktop reads a separate key of its own, `managedMcpServers`, so removing the connector from `mcp_servers` has no effect on Desktop. Removal is the right step on a third-party platform (Amazon Bedrock, Vertex AI, Microsoft Foundry, or an LLM gateway), where the add-ins don't support the Anthropic-hosted connector at `microsoft365.mcp.claude.com`.

Its absence in Excel is expected. The add-ins skip the Microsoft 365 entries that the Enterprise Admin Console sets up for Claude Desktop, so those entries don't appear in the add-ins' "Connectors" menu.